A developer at an online language school is about to ask the cloud team for a new account and an Amazon S3 bucket to hold Claude's safety data. That request takes the other team real effort, so he first wants to be sure that his Anthropic organization can use such a bucket at all.

What he has in mind is customer-owned storage, which keeps a workspace's Sealed Safety Data in a bucket in the customer's own cloud account. It requires access to Enterprise Frontier Safeguards (EFS), which is in beta.

Checking is quick. He opens the Programs page in the Claude Console at platform.claude.com/settings/programs. If the organization has access, the page shows Enterprise Frontier Safeguards with a **Configure** button. Seeing that button settles this prerequisite. Others remain, including an Organization Admin in the Console who gets the setup file and connects the bucket.